Felix makes a visionOS trivia companion that uses web search. His interface lists the searches only after the answer has finished, and he wants people to watch them appear while the text is still arriving.

Claude for Foundation Models, the beta Swift package targeting the OS 27 betas (visionOS 27 included), exposes server-side tool activity during streaming. Each snapshot from `streamResponse(to:)` carries `transcriptEntries`, which he walks the same way he would walk `session.transcript`:

```swift
for try await snapshot in session.streamResponse(to: prompt) {
  for case .response(let entry) in snapshot.transcriptEntries {
    for segment in entry.segments {
      if let activity = entry.claudeServerToolActivity(for: segment) {
        if case .webSearch(let search) = activity.content { print("Searched for \(search.query)") }
      } else if case .text(let text) = segment {
        print(text.content)
      }
    }
  }
}
```

Each segment is either prose or an empty placeholder for a search, fetch, or code run. The session's `ClaudeLanguageModel` needs `.webSearch` in `serverTools:` for searches to occur.